**Q: Am I right that an eval score from today might not be comparable with next month's, even if I never switch models?**

Yes, if your dependencies are unpinned. The audit checklist in Anthropic's eval-audit-and-sweep skill says unpinned dependencies make today's number and next month's number incomparable even on the same model. For reproducibility over time it asks for three things. Dependency versions should be pinned. The task set should be versioned, so that a statement like "v3 scored X" is a stable claim. The environment should be containerised or otherwise specified.